Notability shipped the first version of Notability Learn, its Claude-based study layer, in two months, in time for it to anchor the company's back-to-school release in 2024. Chief Product Officer Marc Provost said the integration went smoothly partly because "we used Claude itself to improve our prompts and fix issues." Further features, including live Smart Notes (real-time summaries of audio recordings), new quiz types, summaries and takeaways, came in later updates timed to new Claude releases.